**Q: I'd like our OpenTelemetry data from Claude Desktop on 3P to show which person was using the app. Which setting does that, and does it change anything else?**

Turn on the boolean key `endUserAttribution` ("End-user attribution"), available since version 1.25927.0. It does three things: it shows the signed-in user's identity in the app, adds that identity to Claude's system prompt, and sends it to your OpenTelemetry collector as `enduser.id`.

The identity comes from the user's sign-in. When sign-in gives none, the OS login name is used. One override affects telemetry: a static `enduser.id` in `otlpResourceAttributes` takes priority over the identity, and it is sent even when `endUserAttribution` is off.